The `settings` source lets an administrator define a Claude Code plugin marketplace inline. If `/status` lists a skill from such a marketplace as ignored, check its plugin entries against two conditions. First, omit `command` plugin entries. Second, give every `npm` plugin entry a `registry` field and a bare `package` name such as `@example/formatter`. That name must contain no version, no URL, and no `npm:` alias.